A data-cleaning agent was restricted to reading one statistics website, but its developer notices a shell command making a request to a different host. The restriction had been placed in `allowed_domains` on the `web_fetch` tool, and that is the gap.

In Claude Managed Agents (beta), a domain list on `web_fetch` does not limit the `bash` tool. `bash` runs any command in the sandbox, including requests to whichever hosts the environment allows, so the network has to be limited separately.

Set the environment's `networking.type` to `limited` and put only the hosts the agent needs in `allowed_hosts`. Keep `allowed_domains` on `web_fetch` too. In a `limited` environment, `allowed_hosts` also limits the web tools, so the statistics site must be listed there, and listing it opens that host to code in the sandbox as well. An entry of `example.com` in `allowed_hosts` does not match `www.example.com`.